**Q: I assumed the MCP community would vote on a new Lead Maintainer if one stepped down. Isn't that how it works?**

No. SEP-2085, "Governance Succession and Amendment Procedures," a Process SEP for the Model Context Protocol (MCP) created on 2025-12-05 and now Final, looked at an open election as a way to pick a successor and turned it down. The stated reason was that an election could be disruptive and slow during a critical transition period. Under the design it accepted, a successor is appointed by the remaining Lead Maintainer(s), or by the Core Maintainers if no Lead Maintainer is left. Because the SEP is Final, it records the design as accepted, and later changes are not reflected in it.